When a ban on one of your Claude API end customers is lifted, how would your system hear about it? As of October 20, 2026, an event type existed for a restriction or ban ending, paired with one for Anthropic imposing it on a user profile (the record identifying that customer). Receiving either meant registering a webhook endpoint through `/v1/organizations/webhooks`, the Admin API's organization webhooks. This was a beta under the `webhooks-2026-10-07` header, with access by request to the Anthropic account team.